The `zoom-apps-sdk` skill is a reference skill in the partner-built Zoom plugin, which is published in Anthropic's GitHub repository anthropics/knowledge-work-plugins. It covers web apps that run inside Zoom meetings, webinars, the main client, or Zoom Phone. Its document version note says the skill is based on `@zoom/appssdk` v0.16.x, the NPM package for the Zoom Apps SDK, and it lists 0.16.26+ as the latest version.